Claude Fable 5.2 matches Claude Mythos 5.1 on five points: a 1M-token context window, a 128K max output, adaptive thinking that is always on, `high` as the default effort on the Claude API, and a reliable knowledge cutoff of June 2026. Base price is where they part. Fable 5.2 costs $8 input / $40 output per million tokens, while Mythos 5.1, which requires verification, costs $10 / $50.